**Which multiagent setups work for Claude Managed Agents on Amazon Bedrock? I was planning on `multiagent_20261001` plus an advisor.**

That plan needs to change. In the Amazon Bedrock beta, `coordinator` is the only multiagent type that Claude Managed Agents supports. The `multiagent_20261001` type isn't available, and advisors aren't either.

Build the orchestration around a coordinator, an agent that lists other agents as its subagents. One detail affects your IAM design: within a coordinator's session, subagents run as the session's IAM role, not the role set on their own agent. AWS's "Add tools and skills" page includes sample requests for the `coordinator` type.